**HTTP `429` on Claude Code's WebFetch domain check**

Too many domain checks from one network can use up a shared limit, and the limit can remain exhausted for minutes. In that state, the endpoint that checks hostnames against Anthropic's domain safety blocklist returns HTTP `429`, and Claude Code's WebFetch tool skips the page. Claude is told to carry on without it, with a single later attempt allowed. The tool result for this case begins `The safety check for domain example.com is rate-limited`, with the actual domain in place of `example.com`.